**Q: I'm new to the anthropics/commerce-agents repo and just found a folder called `merchant-agent/managed-agents`. What is it for?**

That directory runs the repository's merchant agent, the agent a business's staff use to run the back office, as an Anthropic-hosted agent on the Managed Agents API, which is in beta. The work is split between two parties. The Managed Agents platform runs the agent loop and holds the session. The skills, the prompt and the tool contracts come from the commerce-agents repository itself. The merchant agent is defined once there and also runs on the Messages API and the Claude Agent SDK, so this directory is the hosted path among those three.